**Where a Plugin's installation setting comes from**

Members of a Claude Enterprise organization receive one organization-wide installation setting for each organization-owned Plugin, except where an RBAC Group they belong to has a setting of its own. The organization-wide value is either set on the Plugin or taken from its plugin marketplace's default. The Plugins API reports it as `required`, `auto_install`, `available` or `not_available` in `organization_installation_preference`, and marks the marketplace-default case with `organization_installation_preference_inherited` set to true. A member-owned Plugin relies on shares, and the two fields come back null for it.